Charting a token's price, checking a wallet, and comparing exchange volume are the tasks behind three sample requests for a Claude connector. The wordings are "Chart ETH's price over the last 90 days," "Show this wallet's holdings and P&L," and "Compare DEX volume across chains this month," where P&L means profit and loss and DEX means decentralized exchange. All three appear in the Claude marketplace listing for Allium, a connector for blockchain data.